**Misconceptions about eval rounds, for teams tuning a Claude-powered app**

In hill-climbing on an eval, a round consists of one change to the app followed by a re-run of the fixed cases. Several common beliefs about rounds lead to wasted ones.

**"Every idea needs a round."** If the goal is lower cost and the idea is an added instruction, do the arithmetic first. As an illustration, a 150-token instruction in an agent that makes 12 requests per case adds 1,800 input tokens per case. When the predicted saving is smaller than what those tokens cost, the candidate is disqualified on paper.

**"One change at a time can find the fastest setup."** For a latency goal, model, effort and thinking should be measured together in a dedicated search, which then tries other changes in combination on the best of those configurations. Single-change rounds cannot do this.

**"A latency search makes the loop redundant."** The loop continues to provide saved state, and once the search has fixed model and effort, it is where prompt-text changes get climbed.

**"A tight budget just means fewer rounds."** Fewer rounds is one lever among four. The others are fewer reps, a cheaper judge model, and trimming to the discriminating cases. To trim, order the cases by their variance across reps in the baseline run and retain the top K. A closing run of the full set on the baseline and the winning version then confirms the outcome.